**Are Claude prompt cache reads always a tenth of the input price?**

*My cost spreadsheet hardcodes cache reads at 10% of input for every Claude model. Still accurate?*

Not for every model. The price of a cache read, meaning tokens served from the prompt cache, is a share of the base input price that depends on the model:

- **2.5%:** Claude Fable 5.2, Claude Mythos 5.2, Claude Fable 5.1, and Claude Mythos 5.1.
- **5%:** Claude Opus 5.6, Claude Opus 5.5, Claude Sonnet 5.6, and Claude Sonnet 5.5.
- **10%:** other models.

Take Claude Opus 5.5, with input at $4 per million tokens. Your formula gives $0.40, but the real read price is $0.20 per million tokens. Store the percentage per model in the spreadsheet.